**Q: The Claude Code Base Action's advice about using GitHub secrets covers more than the Anthropic API key, doesn't it? We have other tokens in the same workflow.**

Yes. The Claude Code Base Action README says that using GitHub Actions secrets instead of hardcoded values applies to all sensitive values, and it names API keys, access tokens and credentials. The pattern that it shows for the Anthropic key is the one to follow for the others:

```yaml
anthropic_api_key: ${{ secrets.ANTHROPIC_API_KEY }}
```

Each sensitive value is stored as a secret and referenced from the workflow, never written into the file. The README adds a second recommendation about how long tokens last: "We also recommend that you always use short-lived tokens when possible".